**Q: We inherited a backend that still runs on an old Zoom JWT app. What's the path off it?**

Move it to Server-to-Server OAuth, the Zoom flow for backend automation that needs no user interaction. The JWT app type on Zoom Marketplace is deprecated, and the Zoom plugin's authentication-flows guide, in Anthropic's knowledge-work-plugins repository, gives five migration steps in this order:

1. Create a Server-to-Server OAuth app.
2. Request the same scopes.
3. Replace JWT token generation with the OAuth token endpoint.
4. Test all endpoints.
5. Delete the JWT app.

Deleting the JWT app is the final step, after every endpoint has been tested. The OAuth token endpoint shown in that guide is `https://zoom.us/oauth/token`.